**Why a connector tool name can end in 32 hexadecimal characters**

A role's permission list may show a connector tool as a short readable prefix, an underscore and a 32-character hexadecimal hash. This `{prefix}_{32-hex}` value is a stable server-side encoding, applied when the tool's published name uses a character outside `[a-zA-Z0-9_-]` or collides with a reserved form, and the original name is not recoverable from it. Other names appear as published. The field that behaves this way is `tool_name`, on `connector_tool` resources in the Claude API's List RBAC Role Permissions response (role-based access control, Claude Enterprise organizations only).